**Q: I assumed MCP requests were fire-and-forget, where I send one off and nothing has to come back. Have I got that right?**

That describes notifications, not requests. In the Model Context Protocol (MCP), request-result messages always come in pairs. Whoever sends the request expects to get a result back, and each request type has a matching result type. A Read Resource Request, for example, is answered by a Read Resource Result, and a Call Tool Request is answered by a Call Tool Result. MCP does have one-way messages that need no response, but those are a separate category called notification messages, used to inform the other side about events.